`[Text from file <path>]` is the line that opens an entry of saved text when a connector result has been saved to a file, which can happen in some organizations. In a remote session transcript from the Claude Enterprise Compliance API, the tool result holds the file's path and a short preview, then ends with one or more of these entries. They can be missing, for example when the result was too long to show in the conversation.